**Parsing what set a run in motion**

Yuki, a data analyst at a seed cooperative, loads records of agent deployment executions into a table. She wants a column that says what prompted each one and needs the shape of the relevant field before writing her parser.

The record is the deployment run, the `BetaManagedAgentsDeploymentRun` object that the Claude API's beta Run Deployment Now endpoint (`POST /v1/deployments/{deployment_id}/run`) returns. The field to parse is `trigger_context`, which is an object rather than a plain string. In Anthropic's example response its `type` is `"schedule"`, and it carries a `scheduled_at` timestamp:

```json
"trigger_context": {
  "scheduled_at": "2019-12-27T18:11:19.117Z",
  "type": "schedule"
}
```

Yuki maps `trigger_context.type` to one column and `trigger_context.scheduled_at` to another. She keeps the latter apart from `created_at`, a separate top-level timestamp on the same record.